**Worked example: a non-lawyer drafts a takedown for GitHub**

Suppose a small-business owner finds the company's software copied on GitHub and uses the takedown skill from the ip-legal plugin in anthropics/claude-for-legal:

```
/ip-legal:takedown --send
```

The practice profile, the plugin's saved configuration, lists the owner as a non-lawyer under `## Who's using this`.

At Step 5, the skill has Claude confirm the signer. Claude asks who is sending the notice, on behalf of whom, and whether that person holds the authority.

At Step 6, the draft takes shape: sender address block and date, then GitHub's designated DMCA agent as recipient, found through `https://www.copyright.gov/dmca-directory/`. The subject line is "Re: Notice of Copyright Infringement pursuant to 17 U.S.C. §512(c)". The six statutory elements follow, clearly set apart, above a signature line. Claude notes the expected intake path, which for GitHub is its DMCA repo. The owner, not the skill, will submit it there.

At Step 7, the pre-delivery gate asks for four confirmations: ownership or an exclusive license with takedown authority; that licenses, grants and prior consents were checked and the use is unauthorized; that fair use was considered per *Lenz v. Universal* with the conclusion recorded; and approval from whoever has authority to sign.

Because the owner is a non-lawyer, Claude also asks whether an attorney has reviewed the takedown. If the answer is no, Claude prepares a short brief on the work, ownership, accused use, licensing check, fair-use analysis, signer and service provider. The skill's reasoning is that a few thousand dollars of attorney time is materially cheaper than a §512(f) misrepresentation suit.